**Headers for raw video code on Windows**

Code that subscribes to raw video with the Zoom Meeting SDK for Windows pulls in three SDK headers, as shown by the zoom-meeting-sdk-windows skill from the partner-built Zoom plugin. Two come from the `rawdata` folder: `<rawdata/zoom_rawdata_api.h>` and `<rawdata/rawdata_renderer_interface.h>`. The third is needed for `YUVRawDataI420`, the frame object handed to the renderer delegate, and the skill labels it "REQUIRED" in a comment. That header is `<zoom_sdk_raw_data_def.h>`.

```cpp
#include <rawdata/zoom_rawdata_api.h>
#include <rawdata/rawdata_renderer_interface.h>
#include <zoom_sdk_raw_data_def.h>
```